An operations manager, Devin, has a developer on staff who packaged several useful skills for Claude Code. The sales and support staff don't work in a terminal; they use claude.ai and Cowork. Devin assumes the developer must build a second package for them and has started budgeting time for a rewrite.

A separate package isn't needed. A Claude Code plugin is a folder of components, such as skills, agents, hooks, and MCP servers, with a `plugin.json` manifest, and that same folder also installs on claude.ai and in Cowork.

The catch is that some components are Claude Code-only. On claude.ai and in Cowork, the folder installs with a different subset of components, so not everything that works in Claude Code loads there. Before promising features to staff, Devin should have the developer check the component support table, which lists which components load on each surface.